An oncologist has read many protocols whose later chapters could describe any trial. He wants to know what the assessment and statistics chapters of his own draft will be built from.

The clinical-trial-protocol skill from Anthropic's life-sciences repository tells Claude to generate Sections 8-11 adapted to the specific intervention and indication. The selected protocol template supplies the structure and the regulatory requirements. The content draws on four bodies of data:

- the sample size calculation results in `waypoints/02_sample_size_calculation.json`
- the intervention metadata
- the Phase 1 clinical research summary, which comes from the skill's own earlier research stage
- the existing protocol draft

Two quality principles guide the writing: comprehensive over brief, and specific over generic. If the sample size calculation was not performed, the enrollment target from similar trials takes the place of the calculation results.